Clearing out launch paperwork on a Friday, the operations head of a product-description generator for online shops wants to click through every pending Anthropic agreement. All shop traffic still flows through a single path.

One agreement should wait: the **Platform Zero Data Retention terms** on Claude Platform. These terms concern offering zero data retention (ZDR) to end customers, here the shops. Accepting them too early can give ZDR to shops that aren't eligible, and on the models that the eligibility check covers, ineligible end customers must get standard data retention. Before accepting, the team should read how to separate eligible traffic from other traffic. Timing needs planning, because the company receives Anthropic's eligibility list only after it accepts the terms.